**Tracing discovered tool names back to their search**

Linking a set of discovered tools to the search that produced them is a matter of matching IDs. In a Claude API response from Claude 4.5 or a later model, the search call has an ID beginning `srvtoolu_`, and the results block stores that ID in `tool_use_id`. The names are two levels down: `content` is a `tool_search_tool_search_result` object, and its `tool_references` array lists items like `{ "type": "tool_reference", "tool_name": "get_weather" }`. The enclosing block, which belongs in the message history exactly as received, is `tool_search_tool_result`.